# Checklist: reviewing Claude Cowork scheduled tasks after Dispatch turns off

Some scheduled tasks (prompts that Claude runs automatically on a cadence) were created in Dispatch. Their fate when Dispatch turns off for an account depends on location. A task still on your computer stops running, and a task that already moved to the cloud keeps going. Inspect what you have before setting anything up again.

1. **Open the list.** Clicking "Scheduled" in the left sidebar brings up the **Scheduled tasks** page, which shows every scheduled task you have created.
2. **Read the run history.** Upcoming and past runs are visible there on any surface.
3. **Leave working tasks in place.** One that moved to the cloud needs no rebuilding. To see fresh output without waiting for the cadence, run it on demand.
4. **Tidy up.** Pause a task, resume a paused one, or delete what you no longer want. Click into a task to change its instructions, cadence, or approval mode (on the web and in Claude Desktop, if your account has modes to choose from).
5. **Rebuild what stopped.** In Cowork, click "New task" in the upper right and choose "Create with Claude." A task opens with a prompt already filled in, asking Claude to create a scheduled task. Claude may pose multiple choice questions, and once it has what it needs, it outputs the name, the schedule, and what the task does. Click "Schedule" to confirm, and the task is added to the **Scheduled tasks** page.